**Q: Our research agent on the Claude API works on one project over several days, in separate sessions. Each morning it wastes ages figuring out where it left off. What should we change?**

Look at your state artifacts, meaning whatever the agent leaves behind to record the state of its work between sessions. For agents that span multiple sessions, design those artifacts so that context recovery is fast when a new session starts. The measure of a good artifact is how quickly the next session can get back up to speed from it.

For a concrete approach, study the multisession pattern of Claude's memory tool. Anthropic's engineering article "Effective harnesses for long-running agents" covers the same kind of agent and is worth reading alongside it.